Staff at a salmon farm type their pen inspections as loose sentences. The monitoring service, written in Rust, has a struct for an inspection, and its developer has been trimming stray text from Claude's replies before trying to deserialize them.

The Claude Rust SDK does this in one call through structured outputs, which make the response follow a schema. The type derives `serde::Deserialize` and `schemars::JsonSchema`, and its name goes into `parse()`:

```rust
#[derive(Debug, Deserialize, JsonSchema)]
struct Inspection {
    pen: String,
    observation: String,
    net_damaged: bool,
}

let params = MessageCreateParams::builder()
    .model(Model::ClaudeOpus5_6)
    .max_tokens(1024)
    .messages([MessageParam::user(prompt)])
    .build();
let response = client.messages().parse::<Inspection>(params).await?;
println!("{:?}", response.parsed_output?);
```

The SDK transforms the schema of `Inspection`, sends it as `output_config.format` and places the deserialized value in `parsed_output`. Nothing about the format is set on the builder, and the trimming code can be deleted.